"Cyera on Cyera" is Joe Tustin's name for how the cybersecurity company Cyera settled access questions for its Claude Cowork rollout. Cyera used its own platform to map who could reach which Snowflake tables and then re-scoped permissions where needed. The stakes were higher with agents involved: Cyera's research across 2.4 million workers found that employees typically access only 4% of the data they are granted, whereas agents can use whatever their permissions allow.